**Named worktrees, aliases and an "analysis" worktree in Claude Code**

Named worktrees, shell aliases, color-coded terminal tabs and terminal notifications are the Claude Code team's tools for staying oriented across many parallel sessions. Aliases such as `za`, `zb` and `zc` jump between worktrees, and notifications signal when any Claude session needs attention. Many engineers add a dedicated "analysis" worktree, which they use only for reading logs and running queries.